The on-call log at Fatima's company shows only "403" whenever the script that updates spending caps fails, and nobody can tell one failure from another.

The script calls Set Spend Limit, the beta Claude API method `POST /v1/organizations/spend_limits`. That method has two error codes of its own, and they share HTTP status 403:

- `sandbox_egress_restricted`
- `spend_limits_admin_api_writes_not_enabled`

Because the status is identical, Fatima's script has to look in the response body to distinguish them. The code is the value of `error.details.error_code`, so she logs that field next to the status. Her handler also keeps a fallback branch, since any Claude API method can return the general HTTP errors too. For Set Spend Limit, a scope that doesn't match the organization type returns 400.